Calls that unexpectedly go around a team's gateway after an Anthropic Admin API session usually trace back to a setup step that was never reversed. To keep the short-lived `org:admin` token away from any proxy or gateway, the interactive `ant` CLI procedure removes the base URL override before exporting `ANTHROPIC_AUTH_TOKEN`. That shell then skips the intermediary until the override returns. Closing the terminal solves it, as does giving `ANTHROPIC_BASE_URL` its earlier value once the admin token has been unset.